# Troubleshooting: the browser never returns to your callback

**Product:** Claude Platform OAuth (Beta Service; endpoints and behavior can change, and it might not be suitable for production use).

**Symptom:** A person starts the approval flow at `auth.claude.com`, and your callback handler logs nothing: no `code` and no `error`.

**Cause 1: the `redirect_uri` isn't registered.** `auth.claude.com` sends errors to a redirect URI only when it matches one registered on the app. For anything else, it leaves the browser unredirected. The comparison is exact, with no prefix or wildcard matching, so `https://app.example.com/callback/claude` doesn't match a registered `https://app.example.com/callback`. A single exception exists: a local-development URI registered with an asterisk for its port, such as `http://localhost:*/callback`, matches any port.

*Fix:* Send the registered value as is, or register the URI that you send. Registration has limits of its own:

- An app holds no more than 10 redirect URIs.
- Each one uses HTTPS, except local-development URIs on `localhost`, `127.0.0.1`, or `[::1]`, which may use HTTP.
- None contains a fragment.

**Cause 2: the `request_uri` is stale.** The pushed authorization request (PAR) endpoint returns a `request_uri`, which the browser carries to the approval page. It's valid for 10 minutes and for one use. When it has expired or was already used, `auth.claude.com` shows an error page and doesn't redirect.

*Fix:* Make a new pushed authorization request and send the person to the approval page with the new `request_uri`.

**Once the callback fires:** the authorization code in it is also single use, and its window is shorter, at 5 minutes. Exchange it at the token endpoint right away and only once.